At a company that hosts virtual book clubs, a product designer named Olu objects to a record button that shows up in every meeting, including those where it can't work. He asks the developers whether the app can find out beforehand if saving the session is possible.

With the Zoom Video SDK for Web it can. The recording client, obtained with `client.getRecordingClient()` after joining a session, has a method called `canStartRecording()` that checks whether cloud recording is available. A false result means that cloud recording is not enabled for the session. The Zoom plugin in Anthropic's knowledge-work-plugins repository shows the check in its cloud recording guide:

```javascript
const canRecord = recordingClient.canStartRecording();

if (!canRecord) {
  console.log('Cloud recording not enabled for this session');
}
```

Olu's team can read `canRecord` and decide from it whether to offer the button.